**First week on the infra team, and I've been handed two tokens for a Claude Enterprise MCP tunnel. How do people actually deploy the thing?**

You run the tunnel stack, a few containers from Anthropic's published images, inside your network. Pick one of two methods based on where it will live. Helm deploys the stack on Kubernetes, and Docker Compose deploys it on a Linux host. Each setup includes testing a tool call.

Your tokens go to different parts of the stack. The connect token lets `tunnel-client` open outbound connections to Anthropic. The setup token lets the `setup` component add its certificate authority to the tunnel. The third part, `mcp-proxy`, matches each request's hostname to the route for the right MCP server. Run the test from Claude, since only Claude can send requests to the tunnel domain.